Asking for new network access in an NVIDIA OpenShell sandbox (v0.1.2) takes a request body with two parts. One is a statement of intent in `intent_summary`. The other is at least one `addRule` operation, and every such operation must hold a `NetworkPolicyRule` that is both complete and narrow. According to the OpenShell Policy Advisor guide, the agent sends this body to the policy API at `http://policy.local`:

```
POST /v1/proposals
```